A freight company's dispatch service is written in Rust. Drivers send free-form delivery notes, and the developer wants each note to land in a struct without maintaining a separate description of its fields.

The Claude API's JSON outputs, a structured outputs feature that makes Claude's response follow a schema, cover this case. With the Rust SDK, the struct derives `Deserialize` from serde and `JsonSchema` from the `schemars` crate, and its name goes in `parse()`:

```rust
use anthropic::{
    Client,
    types::messages::{MessageCreateParams, MessageParam, Model},
};
use schemars::JsonSchema;
use serde::Deserialize;

#[derive(Debug, Deserialize, JsonSchema)]
struct DeliveryNote {
    recipient: String,
    delivered: bool,
}

#[tokio::main]
async fn main() -> anthropic::Result<()> {
    let client = Client::from_env()?;
    let note = MessageParam::user("Extract the details: left the parcel with Omar Haddad.");
    let params = MessageCreateParams::builder()
        .model(Model::ClaudeOpus5_6)
        .max_tokens(1024)
        .messages([note])
        .build();
    let response = client.messages().parse::<DeliveryNote>(params).await?;
    println!("{:?}", response.parsed_output?);
    Ok(())
}
```

The SDK transforms the type's schema and sends it as `output_config.format`. The deserialized `DeliveryNote` comes back in `parsed_output`, which the code reads as `response.parsed_output?`.